Creating, updating and listing agents from Claude is covered by `agents__create_agent`, `agents__update_agent` and `agents__list_agents`. Versions of an agent have their own tools: `agents__create_agent_version` and `agents__duplicate_agent_version` for making one, `agents__get_agent_version` and `agents__update_agent_version` for reading and changing one, and `agents__list_agent_versions` and `agents__list_agent_versions_depending_on_flow` for listing them. The agents in question are Taktile Agents, and these tools belong to the Taktile connector in the Claude marketplace on claude.com.